A wrong-answer choice is useless if no described line of student reasoning leads to it: nobody picks it, and the student it targeted ends up on another option with no matching row in the interpretation guide, which routes responses for the teacher. To catch this, Claude checks that each distractor is really produced by the error it is supposed to reveal. That check is Gate B, described as the reverse of the single-answer Gate A, in Anthropic's k12-check-for-understanding skill from the repository anthropics/k12-teacher-skills.